To make an agent show the reasoning behind a valuation, the scoring criteria can demand it. One criterion can read "Uses either perpetuity growth or exit multiple method (stated which)". Another can read "Beta, risk-free rate, and equity risk premium are sourced or justified", and a third "WACC is calculated with stated assumptions for cost of equity and cost of debt". All three come from the example DCF model rubric for outcomes in Claude Managed Agents (beta), where a grader scores the agent's artifact against such markdown criteria.